The end-of-support date for your GKE cluster's minor version is a deadline if the cluster hosts Claude Managed Agents (beta) sandboxes. The maintenance exclusion that holds back minor upgrades lasts until then at the longest, and an automatic upgrade to the next minor version can leave sandboxes failing. Upgrade manually ahead of time with the install guide's "Upgrading a GKE cluster" steps. The exclusion is a prerequisite of the `cma-sandboxes` Helm chart, as is a version of 1.35, or of 1.36.3-gke.1767000 or a later 1.36 release.